Which page to open for Claude model prices depends on what else the reader wants to see. Someone weighing price against context window and latency, and who also needs the current model ID, finds all of that for every Claude model on Models Overview (`https://platform.claude.com/docs/en/about-claude/models/overview.md`). Someone who wants today's rate per million tokens, for input and for output, turns to the Claude Platform Pricing page (`https://platform.claude.com/docs/en/about-claude/pricing.md`).